**400 after adding projects to an RBAC-filtered report**

*My C# report sets `RbacGroupIds` and has worked fine. I added `claude_project_id` to `GroupBy` and now get a 400. Bug?*

That's expected behavior. The Usage and Cost Analytics API doesn't let a request that groups by project or project tag (beta, header `analytics-usage-cost-2026-08-24`) also use RBAC groups. Both uses are ruled out: grouping by `rbac_group_id` and filtering with `rbac_group_ids`. The combination returns a `400` error, so remove either the RBAC filter or the project grouping.

When searching other codebases for the filter, its name varies: `rbac_group_ids[]` in cURL, `rbacGroupIds` in Java, `rbacGroupIDs` in PHP, `RbacGroupIds` in C#, and `RBACGroupIDs` in Go.